`status.detail` is an optional string on the Claude Compliance API's `platform_federated_authentication` activity, which logs OIDC token exchanges by federated workloads and authentication attempts by OAuth apps. It holds a human-readable explanation when the exchange did not succeed. The text may include values copied verbatim from the presented token's header, such as `kid` and `alg`, along with error text. For that reason it should be treated as caller-supplied free text.